An org-chart builder wants Claude's scripts to import whole departments. Its import tool describes a manager with reports, who may have reports of their own, and the request is rejected with `Circular $ref detected`.

Programmatic tool calling on the Claude API lets code in a code execution container (version `code_execution_20260120` or later) call your tools, but it refuses an `input_schema` with a recursive `$ref`. To make the tool callable from code, break the cycle.

One method unrolls the recursion: spell out a fixed number of levels, then use the innermost level's `description` to cover anything deeper. The other swaps the recursive property for a plain object whose `description` explains the shape:

```json
"team": {
  "type": "object",
  "description": "A manager with a name and a list of reports, each shaped the same way"
}
```

With the cycle gone, `allowed_callers` can include `"code_execution_20260120"`.